# Chat, project, or Claude Code: choosing how Claude works with a GitHub repository

Three routes connect Claude to code on GitHub. Two belong to the GitHub integration in the Claude apps, which lets Claude read code and answer development questions with that context. The third is Claude Code.

**Should Claude change the repository?** Choose Claude Code when the job involves editing code, running commands, or opening pull requests. The GitHub integration only gives Claude repository content to read.

**Is the code needed for one conversation?** Add the repository to a chat. With your GitHub account already connected to Claude, select **+** at the lower left of the message box and then **Add from GitHub**. Find the repository by searching those you can access or by pasting its URL, and select **Add repository**. Claude places the URL in your message, and you send your question with it.

**Will several chats need the same code?** Use a project, which is a Claude workspace where a set of chats share the same background documents. Here you add chosen files and folders from the repository.

**Has the project been shared?** Then it can't take GitHub content. Only a private project, one that you haven't shared with other people, accepts it. In a shared project the **GitHub** option is dimmed and labeled **Only accessible from private projects**.

| Need | Route |
| - | - |
| Questions in one conversation | GitHub integration, in a chat |
| Code as background for a set of chats | GitHub integration, in a private project |
| Edits, commands, pull requests | Claude Code |